To make a recipe assistant feel responsive, Amara wrote a fake typing animation. It waits for the agent's whole reply and then reveals it letter by letter, which only adds delay.

She can show real progress with the Claude API's beta Managed Agents endpoint Stream Session Thread Events, which streams one thread of a session. Setting its `event_deltas[]` query parameter to `agent.message` makes the connection stream `content_delta` fragments of the agent's message while that message is still being produced.

```
GET /v1/sessions/{session_id}/threads/{thread_id}/stream?event_deltas[]=agent.message
```

Amara appends each fragment to the chat bubble as a preview and drops the animation. The fragments are best-effort, so she replaces the preview with the final event's complete content once it arrives. If the model request ends early through an error or interrupt, no final event comes, and `span.model_request_end` closes the preview.